An analyst facing an unfamiliar table often needs an overview of its contents before asking anything specific of it. In Claude Cowork, getting a table profiled along with a summary of what it holds is the purpose of the `/explore-data` skill. That skill is part of the Data plugin, a set of skills that also covers SQL generation, dashboard specs and metric narratives.